The Programs page of the Claude Console, at platform.claude.com/settings/programs, is where an organization on Claude Models on Google Cloud (Anthropic managed) accepts the terms for the beta Enterprise Frontier Safeguards (EFS). Its **Enterprise Frontier Safeguards** card carries an **Accept terms** button. If the button isn't shown, the same page offers **Open Verification Portal**, and you click **Accept terms** inside the portal. The Verification Portal can ask you to confirm the program requirements first. Accepting the terms turns on the Compliance API for your organization.